Lucia curates a marketplace that rejects plugins launching unpinned packages at session start. After a review, her team agreed that one particular package is acceptable, and she needs a way to record that decision without switching the check off.

The scan-plugins action in anthropics/claude-plugins-community handles exceptions to its static pin check through waivers. These are package-grained and live in a repo-local file, which Lucia passes to the action via the `launch-shape-waivers` input. The line format for that file is described in the action's `action.yml`. A waiver must cover the whole entry: every floating spec of an entry, such as an `@latest` tag or a version range, has to match an adjudicated prefix, or the finding stands. If the plugin launches two floating packages and Lucia waives only one, the entry is still flagged.